**Giving SessionStart and Setup command hooks time to finish**

A SessionStart or Setup command hook that runs for several minutes can still complete while Claude Code is being pre-warmed through the TypeScript Agent SDK, on v0.3.304 or later. Up to 10 minutes of total hook running time is excluded from the 60-second default, which puts the ceiling for initialization at 11 minutes. This allowance disappears once an explicit limit is passed: writing out the default of `60000` makes 60 seconds a firm cutoff, hook running or not. To keep the allowance, omit `initializeTimeoutMs` when calling `startup()`.

```typescript
import { startup } from "@anthropic-ai/claude-agent-sdk";

const warm = await startup({ options: { maxTurns: 3 } });
```